**Q: I run ops finance, so I care more about money and dates than staffing. My understanding is that Anthropic's capacity-plan skill handles budgets and schedules too. Correct?**

Correct. Alongside People, the capacity-plan skill in the Operations plugin of Anthropic's knowledge-work-plugins repository has a Budget dimension and a Time dimension.

Budget covers four things:
- operating budget by category
- project-specific budgets
- variance tracking
- forecast vs. actual

Time covers another four:
- project timelines and dependencies
- critical path analysis
- buffer and contingency planning
- deadline management

Critical path analysis means identifying the chain of dependent tasks that determines when a project can finish. Budget also appears among the constraints that the skill asks you to provide when you run `/capacity-plan`.